A network engineer at a manufacturer gets a request from the plant team: let Claude use the in-house parts lookup tool. The tool runs on the company's private network with no public address, and she would like to leave it that way.

MCP tunnels are built for this arrangement. They connect Claude to MCP servers, meaning servers built on the Model Context Protocol (MCP), inside a private network without exposing them to the public internet. Teams can bring internal tools to Claude with no inbound firewall rules, no public endpoints and no IP allowlisting on the origin.

For the engineer, that removes three pieces of network work from the request. One condition belongs in her reply to the plant team: Anthropic's July 28, 2026 announcement listed MCP tunnels as a research preview.